# Troubleshooting: a Link purchase in Claude Duet didn't go through

This entry covers payments made with Link, Stripe's digital wallet, in Claude Duet (research preview; Pro and Max plans in the US; US payment method required).

**Symptom: I approved the Spend Request, but checkout failed.**
A Spend Request is the payment approval that you give in Link. Approving it doesn't guarantee that the order will be placed, because a business may still decline or block checkout afterward.

**Symptom: Claude Duet can't pay on a particular site.**
Some sites can block Claude Duet from paying. In that case you may need to finish the purchase yourself.

**Symptom: the purchase failed, yet an amount shows as pending.**
Link may place a temporary authorization on your selected payment method when you approve. A failed purchase can therefore appear as pending on that funding method for a while. The final charge is completed only if the merchant completes the purchase. If the authorization remains pending after the failed purchase, contact Link Support.

**Symptom: the payment amount is wrong, or I was charged twice.**
Duplicate or incorrect payment amounts go to Link Support.

**Symptom: I can't approve the request, or my Link account or payment method has a problem.**
Link Support handles approval problems, Link account problems, and payment-method issues. An unrecognized Link payment belongs with Link Support too.

Link Support is at https://support.link.com/topics/link-agent-wallet.